**Hearing about breaking changes and security updates for MCP in Claude.ai**

Security updates, breaking changes and deprecations in Claude.ai's Model Context Protocol (MCP) integration reach users through a GitHub subscription. The same subscription brings notice of new MCP capabilities, of changes in session behavior, and of protocol changes such as the deprecation of SSE or updates to Streamable HTTP. A user receives these notifications after subscribing to the Announcements category in the Discussions of the anthropics/claude-ai-mcp repository.